**Comparison: folder scopes in two Zoom Rooms libraries**

Zoom Rooms has content folders in its Digital Signage library and folders in its background image library. The granular OAuth scopes reference in the Zoom plugin for Claude (`granular-scopes.md` in the plugin's oauth skill, in anthropics/knowledge-work-plugins) lists scopes for both, and it treats them differently. A granular scope is the permission string that the reference pairs with an API endpoint; it names an action and a resource.

| Folder operation | Digital Signage content folder | Background Image Library Folder |
|---|---|---|
| Get | `zoom_rooms:read:digital_signage_library_contents:admin` | `zoom_rooms:read:background_library_folder:admin` |
| Add | `zoom_rooms:write:digital_signage_library_contents:admin` | `zoom_rooms:write:background_library_folder:admin` |
| Update | `zoom_rooms:write:digital_signage_library_contents:admin` | `zoom_rooms:update:background_library_folder:admin` |
| Delete | `zoom_rooms:write:digital_signage_library_contents:admin` | `zoom_rooms:delete:background_library_folder:admin` |

The first difference is the resource. Digital Signage folders have no scope resource of their own and share `digital_signage_library_contents` with the content items. The read scope that gets a signage folder is therefore the same one that lists Digital Signage content items and gets a single content item. Background folders have a dedicated resource, `background_library_folder`, and its read scope covers listing Background Image Library Folders as well as getting one.

The second difference is the number of scopes. Two scopes cover the four signage folder operations, since add, update and delete share one write scope. The background folder operations are spread across four scopes.

The third difference is the suffix. Every scope in the Digital Signage column is also listed with `:master` in place of `:admin`, as it is for all Digital Signage endpoints under Zoom Rooms Content. The background column has no such alternative, because the reference lists background image library endpoints with `:admin` alone.